**My plugin includes a mod that can allow tool calls. Can I see from the eval results when it let something through that the run wouldn't have permitted?**

Yes, on Claude Code v2.1.327 or later. The JSON result of `claude plugin eval` includes `cases[].arms.with[].pluginHookApprovals` on a with-plugin run when that run recorded calls that a mod in the plugin allowed beyond the run's own permission check. It has two fields to read. `approved` names the tool for each such call that ran, and `refused` names the tool for each one the run recorded as refused. Run `claude --version` to confirm your version, and `claude update` if you need to upgrade.